Suppose an admin holds results for three small sales Skills and a draft that combines them under the name `sales-operations`. If the draft's evaluations fall short of what the separate Skills achieve, the merge should not happen yet. If they confirm equivalent performance, the broader Skill can take their place. This is how evaluations govern the consolidation of Agent Skills, the packaged workflow instructions that Claude follows in an enterprise deployment.